A student who wants help working through career questions, without handing the decisions to software or collecting generic text, is looking for a thinking partner. Claude or another AI can fill that role: the student reasons alongside it and keeps the choices. Claude Academy teaches this approach in "AI in career planning," one of the lessons in its AI Fluency for Students course.